**Code review: adding web images to a LlamaIndex script that calls Claude**

A contributor's Python notebook already describes local files with `AnthropicMultiModal`, LlamaIndex's class for prompting Claude with images. The change adds images hosted at URLs and is reviewed against the March 2024 Claude Cookbook notebook "Multi-modal".

```python
from llama_index.core.multi_modal_llms.generic_utils import load_image_urls
from llama_index.multi_modal_llms.anthropic import AnthropicMultiModal

anthropic_mm_llm = AnthropicMultiModal(max_tokens=300)
image_url_documents = load_image_urls(image_urls)
response = anthropic_mm_llm.complete(
    prompt="Describe the images as an alternative text",
    image_documents=image_url_documents,
)
print(response)
```

**Comment 1, on the loader.** This matches the cookbook. `load_image_urls` comes from `llama_index.core.multi_modal_llms.generic_utils` and converts a list of URLs into image documents, the loaded form that `complete` accepts. Define `image_urls` as a list even when it holds one address, as the cookbook does.

**Comment 2, on the plan for a second "describe URL" function.** A separate function is unnecessary. Documents from `SimpleDirectoryReader` (local files) and from `load_image_urls` (web images) enter `complete` by the same keyword, `image_documents`. One describing function can serve both, with only the loading line varying.

**Comment 3, on the install cell.** It lists `llama-index` alone. The cookbook runs `%pip install` for four more packages: `llama-index-multi-modal-llms-anthropic`, `llama-index-embeddings-huggingface`, `llama-index-vector-stores-qdrant` and `matplotlib`. Please bring the cell in line with that set of five.

**Comment 4, on `max_tokens=300`.** The value is copied from the cookbook, where the constructor names no model. In the recorded run, the description of the local Prometheus paper card image was left unfinished, and its final words were "The diagram uses". Read the printed output for your own images and confirm that it is complete.